**A 404 while streaming a session thread**

A 404 on a Claude Managed Agents (beta) stream URL means the path or an ID is wrong, or the request has no managed-agents beta header. One path mistake to check is an extra `events` segment after the thread ID. That segment belongs to the session-level `/events/stream` route, and `/threads/{thread_id}/events/stream` does not exist. The correct request for a thread's events is:

```text
GET /v1/sessions/{session_id}/threads/{thread_id}/stream
```